# Test plan for a TypeScript wrapper around Claude API responses

**Scope.** The wrapper reads each Messages API response and picks the application's next step from `stop_reason`, the field that says why generation stopped. It also reports when a fallback model answered a Claude Fable 5.2 (`claude-fable-5-2`) request that used the beta `fallbacks` parameter, which re-runs a declined request on another model. Each case below uses a stubbed response.

| Case | Stubbed `stop_reason` | What it represents | Expected wrapper behavior |
|---|---|---|---|
| 1 | `end_turn` | Claude finished naturally | Return the answer |
| 2 | `stop_sequence` | A custom stop sequence was hit | Report it separately from case 1 |
| 3 | `max_tokens` | Output reached the request's `max_tokens` limit | Flag it as cut off, and advise a higher limit or streaming |
| 4 | `tool_use` | Claude wants a tool called | Execute the tool and continue |
| 5 | `pause_turn` | The model paused in an agentic flow | Resume it |

**Fallback detection.** The expression under test is:

```typescript
const servedByFallback =
  (response.usage.iterations ?? []).some(
    (entry) => entry.type === "fallback_message",
  ) && response.stop_reason !== "refusal";
```

- Case 6 leaves `usage.iterations` out. The `?? []` guard must keep the code from throwing, and the result is false.
- Case 7 imitates a sticky turn: a `fallback_message` entry is present, no `fallback` block appears in `content`, and the stop reason is `end_turn`. The result is true, and the wrapper reports `response.model` as the serving model.
- Case 8 pairs a `fallback_message` entry with `refusal`. The result must be false, because the fallback model itself refused.